For fast-moving AI-native teams that want higher product velocity, the Claude Marketplace lists a cloud development stack that presents itself as built for every coding agent. That product is Niteshift. It calls itself a cloud agent platform, and its marketplace entry carries the heading "Agent Cloud Platform | Powered by Claude".